Two shift leads at a wholesale bakery share an approval screen for flour orders that an agent proposes. One rejects an order from her tablet. The other, who opened the prompt earlier, approves it a minute later, and the order goes out.

In Claude Managed Agents (beta), a custom tool call, one that your own code runs, can close while someone is still approving it, such as after an interrupt or another client's denial. A simple Python branch keyed on `evaluated_permission` doesn't notice:

```python
if event.type == "agent.custom_tool_use" and event.evaluated_permission == "ask":
    approved = approved_by_user(event.name, event.input)
    client.beta.sessions.events.send(
        session.id,
        events=[
            {
                "type": "user.tool_confirmation",
                "tool_use_id": event.id,
                "result": "allow" if approved else "deny",
            },
        ],
    )
    if approved:
        result = call_tool(event.name, event.input)
```

Here `approved_by_user` and `call_tool` are the bakery's functions. Nothing checks whether the call is still open after the person answers, so the tool still runs. An app with slow approvals or several clients has to account for that gap.